`sample_size_calculator.py` is the utility script shipped with the clinical-trial-protocol-skill in Anthropic's anthropics/healthcare repository. It performs statistical power analysis, and the skill labels it as validated:

```
scripts/
└── sample_size_calculator.py   # Statistical power analysis (validated)
```

The skill's README still cautions that generated protocols do not substitute for review by a professional biostatistician.